**Signing in to an MCP server that runs on an SSH host**

When an MCP server in a Claude Desktop SSH session is waiting for you to sign in, the link comes from one machine and gets opened on the other. A terminal on the remote machine supplies the sign-in link, and your computer's browser is where you open it. To confirm that this is the situation, enter `/mcp` in the prompt box, select the server in the **MCP servers** dialog, and look for the status line `Needs a browser sign-in on <host>.`